**Q: Doesn't "Sign in with Claude Console" in Claude Desktop create an API key in our organization each time? I was planning to track those keys.**

That was the earlier behavior. Claude Desktop v3.1623.0 (2026-10-20) changed "Sign in with Claude Console" in third-party (3P) deployments so that it keeps the user's sign-in instead of creating an API key in the organization.

Existing keys did not fall out of use at the moment of the update. If an earlier version created a key for a user, the app keeps using that key until the user next signs in. Such a key can still be in active use on an updated device.